**Suggested prompts in the Code tab**

A suggested prompt is a proposed next message that the Code tab of Claude Desktop can display as gray text in the prompt box after Claude has replied. It is visible only while the box is empty and no files are attached. Claude Code builds each suggestion from your conversation by making a short request in the background, and that request is not free: it counts toward your plan's usage limits or adds to your API costs.